If a plant has no routing data, rung 1 of the machine-hours ladder does not exist, and if it has no operation actuals, rung 2 does not exist either. Either gap is reported part by part. The inputs that fill those rungs can arrive through consolidated dataset v4, in its `routings` and `operation_actuals` tabs, or as a standalone routing file and actuals file. Reading them is the job of the hours step in `quote-build`, a quoting skill in Anthropic's Claude for Manufacturing plugin.